**1M tokens: default and maximum context for Claude Opus 5**

The context window of Claude Opus 5 is 1M tokens. That single figure serves as both the default size and the maximum size. A context window is the amount of content, measured in tokens, that the model can work with at once. Three capabilities of Claude Opus 5 stay consistent throughout the window: instruction following, tool calling, and reasoning.